**Unexpected values in a dashboard**

A platform engineer's dashboard reads `claude plugin list --json` from Claude Code and accepts only three scope values. It chokes on `session`, and on a version that reads `unknown`. Both are valid output.

The `scope` field depends on the kind of plugin. Installs report `user`, `project`, `local`, or `managed`. Plugins found in a skills directory report `user` or `project`. Session-only plugins, loaded with `--plugin-dir` or `--plugin-url`, report `session`. Plugins synced from claude.ai report `synced`, and built-in plugins report `user` or `managed`.

The `version` string also has two origins. For a marketplace install it is the version that Claude Code computed at install time. For any other plugin it is the `version` in the plugin's manifest, or `unknown` if the manifest declares none. He widens the list of accepted scopes and lets `unknown` through.